Requesting audio and a transcript together from a Zoom RTMS stream takes the value 9, the sum of 1 for audio and 8 for transcript. The partner-built Zoom plugin for Claude uses it in its sample signaling handshake:

```javascript
media_type: 9                   // Audio(1) + Transcript(8)
```

That handshake also needs a signature, which the example builds from `CLIENT_ID`, the meeting UUID (or the session ID for Video SDK), `payload.rtms_stream_id` and `CLIENT_SECRET` by passing them in that order to `generateSignature`.